**Odd one: Claude Code works fine on our corporate network, but it can't connect to the Claude in Chrome extension. We have IP allowlisting turned on for Claude. Could that be related?**

Yes, that pattern matches a proxy egress mismatch. Claude Code reaches the Claude in Chrome extension over a WebSocket bridge at `bridge.claudeusercontent.com`. Anthropic checks connections to that host against your organization's IP allowlist, using the address each connection arrives from.

If your proxy sends traffic for that host out through an address missing from the allowlist, the connection to the extension fails while the rest of Claude Code keeps working. Find out which egress address the proxy uses for `bridge.claudeusercontent.com`. The preferred fix is to route it through the same egress as `claude.ai` and `api.anthropic.com`.